`npm run sentry-login` is the OAuth helper in the Sentry autofix quickstart for Claude Managed Agents. It is the fix for a 403 from Sentry inside a tool result, which means the grant lacks the skill or the organization rejects user-bound OAuth tokens; during sign-in, approve **Inspect Issues & Events** and **Seer**. A 403 that persists is covered under "Known limitations" in the README. The helper also refuses excess access: if the token reports a scope outside `SCOPES` in `src/sentry-login.ts`, it says Sentry "granted more than this quickstart asked for", stores nothing, and leaves the old credential untouched.